**"Claude didn’t get the access it needs"**

Lena, a marketing writer, clicks quickly through Google's screens while signing in to Claude Desktop. Back in the app she sees:

```
Claude didn’t get the access it needs
```

Her company uses Claude Desktop on 3P with Claude Models on Google Cloud (Anthropic managed), meaning the Claude API run by Anthropic with billing through Google Cloud. Employees connect with in-app Google sign-in: they click **Sign in with Google Cloud** and finish in the browser, on Claude Desktop 19.28495.1 or later.

This message points to Google's permission page. The check is whether Lena selected the checkbox on that page. When she reports the error, support asks her exactly that. If she skipped it, she goes through the sign-in once more and selects the checkbox when the permission page appears.